**Bold headings and bullets in an image description**

Asked "What is in the above image?" about a sunset illustration, `claude-opus-5-6` answered in Anthropic's sample Messages API response with bold labels and bulleted lists. A fragment of the string shows the Markdown:

```
**Birds:**\n- Three small silhouetted birds flying in the upper-left portion of the sky
```

The whole description sat in one content block of type `text`. The exchange counted 1030 tokens of input and 350 of output, which appear under `usage` as `input_tokens` and `output_tokens`. The reply closed with `stop_sequence` set to `null` and a `stop_reason` of `"end_turn"`.